Migration from Claude Opus 5.6 to Claude Fable 5.2 begins with four areas that differ from the Claude Opus 5.5 path: what happens to thinking blocks (earlier reasoning) when a conversation switches models, which fallback models are named, the schema complexity limits of structured outputs, and prefix checks on edits to earlier turns. With those planned, follow the Claude Opus 5.5 steps and treat `claude-opus-5-6` as the ID being replaced. Prices, rate limits and default effort are the same on both Opus versions.